**My plan is to try each public key against each checkpoint signature until something passes. Is there a cleaner way?**

Yes, the signature tells you which key to use. On a checkpoint from the Access Transparency transparency log (beta, Compliance API), base64-decode the last value of a signature line. Its first 4 bytes are a `key_hash`, which `GET /v1/compliance/transparency_log/keys` lists as 8 lowercase hex digits per key. Everything after those bytes is the signature. In Python:

```python
import base64

decoded = base64.b64decode(value)
key_hash, signature = decoded[:4].hex(), decoded[4:]
```

Find the `log_keys` entry with that `key_hash` and verify with it. Two kinds of line are ignored: one naming an origin (log name) other than yours, and one whose key hash matches no key you hold.